# Walkthrough: one span delivery from the Claude API, step by step

Suppose an organization has an OpenTelemetry destination, the setting that points the Claude API at an OTLP/HTTP endpoint, and suppose that endpoint rejects compressed bodies. Here is how a single delivery of spans can unfold.

**First request.** The API connects, and the endpoint has 5 seconds to complete the TLS handshake. The request body is compressed with gzip, and the request carries these headers along with the destination's own:

```
Content-Encoding: gzip
User-Agent: Claude-Platform
```

On Claude Platform on AWS, the request's source IP address can change, so the endpoint should authenticate it by a request header and not by an IP allowlist.

**Rejection.** The endpoint answers `415` within the 5 seconds it has for response headers. That status, like `400`, `406` and `422`, makes the API send the same spans again immediately, uncompressed. For about a day, later requests to this destination usually skip compression too.

**Resend.** The second request has the same two 5-second limits, but it gets no fresh overall budget. A delivery times out after 10 seconds in total, resend included. If the first exchange used 7 seconds, 3 remain.

**Timeout.** Say the endpoint doesn't finish in those 3 seconds. A timeout is retryable, so the API tries again later, a limited number of times. The same holds for connection, TLS and DNS failures, an invalid address, and `408`, `429` or `5xx` responses. Other failures aren't retried.

**Outcome.** Delivery is at least once, so the endpoint can end up with the same span twice; the trace ID and span ID identify duplicates. It is also best effort: a span can be lost before delivery, and the API can't send a lost span again.